A session on the Claude web app is created when you log in at claude.ai, and its duration is 28 days. That duration determines how long you remain logged in to your Claude account if you are inactive on the web app. The figure concerns inactivity: taking an action on claude.ai refreshes the session automatically, every hour, to a new 28-day period counted from that moment.